Office managers at architecture studios are wary of a meeting-minutes app that sends them to another site to approve charges. One asks how she'll know which product she's authorizing, and whether she can stop partway through.

Both answers come from the design of the approval page for Linked billing, the beta Claude API feature that lets a customer's Claude organization pay for an app's usage. The page is Anthropic's, at `auth.claude.com`. Each of its screens, from selecting an organization to the final review, displays the app's name, so she can check it at any step. Each screen also has a **Cancel** button. If she clicks it, no connection is made, and the app receives `access_denied` when the browser returns.